**Where the API posts a destination's traces**

Traces go to one of two addresses. A telemetry destination that has no URL of its own for traces receives them at its top-level `endpoint_url` with `/v1/traces` added to the end. A destination that does have a full trace URL receives them at that URL. The Anthropic Terraform provider's `anthropic_telemetry_destinations` data source shows which case applies in `items.traces.endpoint_url`, which returns the full URL exactly as it was registered, or `null` when there is none.

```
null      ->  items.endpoint_url + /v1/traces
not null  ->  items.traces.endpoint_url
```